Cheaper runs were the goal for an image alt-text writer on the Claude API. The subagent asked to help cut cost proposed dropping half the style rules and editing a legacy template that the team had frozen.

It was missing the round's constraints. Each eval hill-climbing round has one target metric with a direction, guardrail metrics that must hold, and a list of things not to touch. All three go into the analyzer subagent's prompt:

```
This round's target is `<metric>` (`<higher|lower>` is better); `<guardrail metrics>` must not regress. The off-limits list is: `<...>`.
```

For this app the developer fills in cost as the target with lower being better, description accuracy as the guardrail, and the frozen template as off-limits. On round 1 the target is the goal agreed before the loop started.